Can a developer read Claude's reasoning from the thinking event of a Claude Managed Agents session? No: the event reports progress, and none of the text of Claude's thinking comes with it. A dashboard that watches the session can use it to update an activity indicator, but a panel meant to display the reasoning would get nothing from it to show. The event that behaves this way is named `agent.thinking`.